A developer of a travel itinerary planner has her identity provider mint one signed token and intends to use it everywhere her server identifies itself to Anthropic. When creating the rule for her server's account, she left the audience field empty.

In Linked billing, the beta feature that lets customers pay for Claude usage through their own Claude organization, two checks involve an audience. Client assertions sent to `auth.claude.com` must carry exactly the OAuth app's **Expected audience** in their `aud` claim. The **Client authentication** tab shows that value once the settings are saved.

Separately, a federation rule lets the back end call the Claude API as the operator service account, the non-human account that bills customers. When that rule's audience is blank, it usually differs from the **Expected audience**. She then needs two JWTs, one for each audience.